Developers at a telehealth company see a `HIPAA configured` tag in the Claude Code footer, and their manager takes it to mean that cloud work can begin. The tag doesn't settle the question, because local sessions show the same result under the earlier (local mode) HIPAA configuration and under the unified one.

The unified HIPAA configuration is the Claude Enterprise organization setting, for organizations that handle protected health information under a Business Associate Agreement with Anthropic, that includes cloud sessions, cloud scheduled tasks, and Remote Control. To check for it, an Owner opens **Organization settings > Data and privacy** (claude.ai/admin-settings/data-privacy-controls) and looks below the **HIPAA configuration** row. A **Unified HIPAA configuration** row with a check mark and no button means that the unified configuration is applied.